Protection against CSRF, or cross-site request forgery, during a Zoom App's OAuth flow depends on checking the callback against a value the app saved earlier. The app creates that value with cryptographic randomness, keeps it, and confirms it on the callback. In OAuth terms the value is the `state` parameter, and the Zoom plugin's zoom-apps-sdk skill calls for this validation every time.